# Retrospective: a logistics team's first quarter with Claude, March to May 2025

This invented case follows a team that had a chat feature written against OpenAI and a back end in Java and Ruby.

**March, week one: the quick test.** The team wanted to see Claude Sonnet 3.7, which had launched on February 24, 2025 as Anthropic's most intelligent model at that time. Its appeal was one model with two ways to think, either near-instant responses or extended thinking shown step by step. Nobody wanted to rewrite code for a trial. The OpenAI-compatible API endpoint, available since February 27, 2025, made that unnecessary. The team changed the API key, the base URL, and the model name in the existing integration. The compatibility layer supported core chat completions functionality, which was enough to compare answers.

**March, week three: planning tools.** The next milestone was a shipment lookup tool that Claude could call. The team noted that Anthropic had released a token-efficient tool use implementation on February 24, 2025, which improved overall performance when using tools with Claude.

**April and May: choosing SDKs.** The team's rule was to ship only on stable SDK releases. Java qualified first, leaving beta on March 31, 2025. The Ruby SDK launched in beta on April 9, so the Ruby service waited for the first stable release on May 21, 2025. A proposed Go worker would have waited a day longer. The Go SDK had moved from alpha to beta on March 31 and became stable on May 22, 2025.